**I have a working connector, but I'd like Claude to know when it should reach for my tools. Can I ship that guidance along with the connector somehow?**

A plugin does this. It can bundle your connector, which is an MCP server as people using Claude see it, with a skill that teaches Claude when to use that connector. For example, a plugin could pair the quickstart's `roll_dice` connector with a skill describing when Claude should use it. You can then submit both to the directory, where submitted servers go through review so people can find them in Claude. A plugin is also the route if you want to package skills with an existing connector rather than write a server yourself.